`continue` is the wrong way to skip already-seen events in a Claude Managed Agents stream loop. If a terminal event was already in the `events.list()` history, `continue` jumps past the `break` checks and the loop never exits. Put the seen-ID test around the handler alone, as in this TypeScript loop body (`handle` is application code):

```ts
if (!seenEventIds.has(event.id)) {
  seenEventIds.add(event.id)
  handle(event)
}
if (event.type === 'session.status_terminated') break
if (event.type === 'session.status_idle' && event.stop_reason.type !== 'requires_action') break
```

Written this way, a duplicate is not handled twice, yet it can still end the loop.